**Q: Partway through my app's session I want a stricter URL allowlist on the browser toolset. How do I swap the option on the existing instance?**

You don't change it on the existing instance. To change an option of the beta browser toolset (`browser_toolset_20260801`) in the Anthropic TypeScript SDK, whether `urlPolicy`, `filePolicy`, `confirm`, `configs` or `toolConfigs`, construct a new toolset and a new tool runner:

```ts
const browser = new MyBrowser(backend, { urlPolicy: examplePolicy(['example.com']) });
const runner = new Anthropic().beta.messages.toolRunner({
  model: 'claude-sonnet-5-6',
  max_tokens: 1024,
  tools: [browser],
  messages: [{ role: 'user', content: 'Open example.com and tell me the page heading.' }],
});
```

`MyBrowser` is your driver and `examplePolicy` is your own policy function. The runner never closes a browser, so closing it remains your task.